This Python line fails on every ordinary turn of a Claude Managed Agents session, where `event` is a `session.status_idle` event parsed into a dictionary:

```python
refused = event["stop_details"]["type"] == "refusal"
```

Turns that weren't refused always have `null` in that position, and a turn refused by a safety classifier sometimes does too. The handler must test for `null` first and, when it finds it, turn to `stop_reason.type`. Only a refused turn ever fills in the field, which is `stop_details`. The behavior is in beta on Claude Platform on AWS and the Claude API.